**Token usage, Opus 5.5 vs. Opus 5, in Box's tests?**

Claude Opus 5.5 needed a third of the tokens that Claude Opus 5 used to reach the same level of quality in Box's evaluations. Box, an Intelligent Content Management platform, arrives at its quality scores by grading the deliverables that AI agents produce on expert-built test cases, using rubrics of weighted criteria written by experts. Token counts are tracked on the same run, alongside cost, time to finish and tools called. The figure reflects Box's own evaluations.